To get a Slack channel set up for Claude Tag through the beta Claude Tag API, send a POST to `/v1/organizations/claude_tag/slack_channels`. The response is the channel, including its identifier. Sending `settings` with the request is optional, and a `settings` value that is sent is handled just as an update would handle it. This endpoint is called Set Up Slack Channel.